**Batch versus single-item operations in Zoom Contact Center campaigns**

The Campaigns tag of the Zoom Contact Center API has 21 operations under `/contact_center/outbound_campaign/`, spread across `campaigns`, `contact_lists` and `dnc_lists`. As listed in the Contact Center reference of the partner-built Zoom plugin (anthropics/knowledge-work-plugins), the contact and phone resources differ in which changes are made in bulk and which are made one item at a time.

| Resource | Batch operations | Single-item operations |
|---|---|---|
| Campaign contact lists | PATCH on `contact_lists` (`Batchupdatecampaigncontactlists`) | POST on `contact_lists` (`createCampaignContactList`); GET, PATCH, DELETE on `contact_lists/{contactListId}` |
| Contacts in a list | PATCH on `contact_lists/{contactListId}/contacts` (`Updateabatchofcontactsonacampaigncontactlist`) | POST on the same path (`createCampaignContactListContact`); GET, PATCH, DELETE with `/{contactId}` appended |
| DNC list phones | POST (`batchCreateCampaignDncListPhones`) and DELETE (`batchDeleteCampaignDncListPhone`) on `dnc_lists/{dncListId}/phones` | None listed |

For contact lists and their contacts, the batch operation is an update, sent as PATCH to the collection path, while the same method on an item path changes only one list or one contact. DNC phone numbers work the other way around: creation and deletion are the batch operations.

Each of the three collections can also be read with GET. The operation `listCampaignContactLists` returns campaign contact lists from `/contact_center/outbound_campaign/contact_lists`, `listCampaignContactListContacts` returns the contacts of one list, and `listCampaignDncListPhones` returns the phone numbers at `/contact_center/outbound_campaign/dnc_lists/{dncListId}/phones`. Note that the batch delete operation ID ends in the singular "Phone", whereas the list and batch create IDs end in "Phones".